Proving account ownership and then applying to the program: those two jobs make up a command-line request for Amazon Bedrock zero data retention (ZDR) access on behalf of your customers. Both run under a role holding `sts:GetWebIdentityToken` and `sts:TagGetWebIdentityToken`, on version 2.42.0 or newer of the AWS CLI.

```bash
aws iam enable-outbound-web-identity-federation

aws bedrock start-trusted-access-program-account-application \
  --program-identifier anthropic-zdr-platform \
  --region us-east-1
```

The `iam` command enables outbound identity federation, through which AWS confirms to Anthropic that you own the account; `FeatureEnabled` signals it was on before. The application itself is `start-trusted-access-program-account-application`.